**A web page slipped injected instructions into my agent's tool result. I deleted that text from the transcript and set `drop_block`. Is the transcript clean now?**

Not yet. Deleting the text edits the history, so later thinking fails the Claude API's preserved-thinking check. Setting `prefix_mismatch_behavior: "drop_block"` keeps requests succeeding, but it leaves that invalid thinking in your stored history. After removing injected text, a secret or personal data, strip the thinking by hand.

Remove the block that the 400 error names and every later `thinking` and `redacted_thinking` block, and leave them out. If the history has `role: "system"` messages or two same-role messages in a row, remove all such blocks. Manual stripping is also the route when the setting can't be sent or when thinking is off.